# Briefing for Support Leads: Anthropic's Customer Support Plugin

**What it is.** The Customer Support plugin is one of the plugins in Anthropic's knowledge-work-plugins GitHub repository. These plugins bundle skills, connectors, slash commands and sub-agents for a specific job function, and this one serves support teams.

**Where it runs.** Cowork, Anthropic's agentic desktop application, is the environment it was primarily designed for. Claude Code can run it as well.

**What it provides.** Five kinds of work are covered: ticket triage, escalation management, response drafting, customer research and knowledge base authoring.

**Which skills are included.** There are five, one for each of those areas:

- `ticket-triage`
- `customer-research`
- `response-drafting`
- `escalation`
- `knowledge-management`

**An example of daily use.** The `/draft-response` command writes a professional customer-facing reply that takes account of the situation, how urgent it is and which communication channel it will go through. The README illustrates it with this request:

```
/draft-response Customer escalation — their integration
has been down for 2 days and they're frustrated
```

The illustrated draft is empathetic and professional. It acknowledges the frustration, takes ownership, lays out a clear action plan with a timeline and offers a call.

**How it is installed.** Two commands are needed, in this order. The first adds the repository as a plugin marketplace, and the second installs the plugin by its name, `customer-support@knowledge-work-plugins`.

```
claude plugin marketplace add anthropics/knowledge-work-plugins
claude plugin install customer-support@knowledge-work-plugins
```